# Decision guide: will Claude Code 2.1.309 ask, deny or refuse?

Claude Code 2.1.309 changed how three kinds of shell command are handled. Work through the questions to predict the result.

**Is the command `sed -i`?**
Expect the standard Bash prompt. The command runs as written, and the simulated file-edit preview that earlier versions used is gone. Decide with care before approving, because `/rewind` no longer restores the edit. In this respect `sed -i` matches other Bash edits.

**Is it a dangerous `rm` or `rmdir` in bypass permissions mode, in the Desktop app or VS Code?**
Expect an immediate denial with a hint to rewrite the command. Version 2.1.309 made this change to the dangerous-command prompt so that unattended sessions keep going. The change was stated for those two surfaces and that mode.

**Is it a command that your settings exclude from the sandbox, while the sandbox is enabled but cannot run?**
Expect a question before the command writes to paths on the sandbox's write list. The unsandboxed fallback is refused in this situation.

| Situation | Result in 2.1.309 |
|---|---|
| `sed -i` | Standard Bash prompt, not restored by `/rewind` |
| Dangerous `rm` or `rmdir`, bypass permissions mode, Desktop app or VS Code | Denied at once with a rewrite hint |
| Excluded command writing to write-list paths, sandbox enabled but unable to run | Asks first |
| Unsandboxed fallback, sandbox enabled but unable to run | Refused |